A release engineer has copied the workflow, installed his company's own App and stored its credentials. He wonders what remains before that App is the one deciding whether a change has enough approvals, and whether he can now drop the rule that makes developers update their branches.

Two steps finish the hard gate in Anthropic's pr-review-crew quickstart. First, he sets the gate under `[review]`:

```toml
[review]
gate = "app"
```

Second, he pins the required check `review-crew / people` to his GitHub App. The up-to-date rule has to stay. His App counts from the same GitHub list of changed files that the crew uses, and a branch that is behind can merge changes that list does not show, such as edits to a file that an earlier merged commit moved.